**Admin API requests for organization webhook endpoints**

The Admin API manages organization webhook endpoints, the URLs where Anthropic sends events about your organization (Claude API, beta). These requests cover listing, creating, getting, updating, and deleting, in that order:

```
GET    /v1/organizations/webhooks
POST   /v1/organizations/webhooks
GET    /v1/organizations/webhooks/{webhook_endpoint_id}
POST   /v1/organizations/webhooks/{webhook_endpoint_id}
DELETE /v1/organizations/webhooks/{webhook_endpoint_id}
```

The update request can change five fields: `url`, `name`, `description`, `enabled_events`, and `state`. Each request needs the `anthropic-beta: webhooks-2026-10-07` header.